Daily, weekly or monthly: these are the three reset windows available to a spend limit in the Claude platform's organization API. Whichever window is chosen, the limit's `amount` restricts spend inside each window, and the limit resets from one window to the next. The choice is written as `"daily"`, `"weekly"` or `"monthly"`, values of the type `SpendLimitPeriod`, and it is stored in the `period` field of the `SpendLimit` object.